# Troubleshooting: an extensions info entry is marked Untrusted in the MCP Inspector

**Symptom.** In the MCP Inspector web client (2.21.0 or later), you open **Connection Info → Server Card** for a Streamable HTTP or SSE server, and an entry under **Extensions info** carries an **Untrusted** badge.

**Background.** A Server Card is a static JSON description of a remote MCP server, and its remotes can carry `extensionsInfo` entries. The Inspector lists each with a badge. **Trusted** requires that the card arrived over HTTPS, from the same origin as the remote's URL, without a cross-origin redirect.

**Diagnosis.** The badge gives one of five reasons:

- "Card fetched over HTTP"
- "Card hosted on another origin"
- "Redirected from another origin"
- "Inline catalog entry"
- "Remote URL has unfilled variables"

For the first three, read the **Source** line. It reports whether the fetch used HTTPS and whether the card came from the same origin or, if not, every origin a redirect passed through. It also tells you whether the card was found at the location saved at import or at the reserved `<server URL>/server-card`, and it gives the fetch time and the `ETag`.

**Effect.** An untrusted entry is displayed for information only and is never used. That matters where the Inspector consumes an entry, as its Events webhook receiver does with signing keys: only a trusted entry qualifies.

**What the badge does not explain.** If a feature is missing from the interface, look elsewhere. An `extensionsInfo` entry, trusted or not, never switches a feature on and never hides one. Support for an extension is decided by the capabilities the server negotiates.